A technical writer at a software vendor has been asked to summarize her team's new licensing guidance so that the shared agent can tell when to pull it in. Her draft runs three paragraphs and also touches on invoices, which the billing team already handles.

Anthropic's single-agent-loop-kit sets two rules for this summary in its `CONTRIBUTING-skills.md` template. The guidance is a skill, something that the agent loads on demand, and the summary is its description. First, the description says what the skill covers and when to load it, in one or two sentences. Second, it does not overlap with any existing skill, and the checklist adds, "Read the others first."

She reads the other skills, removes the invoice material, and cuts the draft to two sentences: one on coverage and one on when to load it.